An IT manager at a regional construction company has heard that people can call an AI assistant into their chat conversations by mentioning it. His company does its messaging in Microsoft Teams, so he asks whether the same thing works there today.

Anthropic's product page for Claude Tag, the product in which users type @Claude to bring Claude into a conversation, lists Microsoft Teams as "Coming soon." According to Anthropic, users will tag @Claude in Teams, where it will read the conversation, understand context and respond in real time.

The manager should therefore treat Teams support as announced and still to come. The place where Claude Tag is listed as available is Slack, for Claude Enterprise and Team customers.